How long should a client pause once it has been rate limited by the Claude Tag API, the beta that lets Claude Enterprise organizations manage Claude Tag in Slack? The response states the delay in seconds, and the request can be resent after that wait. This applies to every `429`, including one that a channel setup request receives because of Slack's own rate limits. The header that carries the number is `retry-after`.